Five platforms share a single identifier for Claude Opus 5.5. A developer who moves from the Claude API to Microsoft Foundry or to Claude Platform on AWS keeps the same model string, and so does one who uses Claude Models on Google Cloud in either its Anthropic managed or its Google managed form. On each of them, the model ID to specify is `claude-opus-5-5`.